Jamal runs a team of housing inspectors and owns their new Claude organization. He keeps looking through the guided setup for a place to connect the agency's login system, and he has noticed that none of his inspectors are listed yet.

In Claude for Government, single sign-on and provisioning are configured by the tenant administrator, not in the organization setup wizard, so there is nothing for Jamal to connect at the Welcome step. His inspectors will appear in the organization once they sign in through the tenant's identity provider. One condition applies: the tenant administrator's routing rules must send them to this organization. If an inspector has signed in and still doesn't appear, Jamal's next move is to ask the tenant administrator whether the routing rules direct that person to his organization.